**I've built plenty of event-driven systems. What's the expected behavior for an MCP host app when it comes to server change events?**

An AI application that uses the Model Context Protocol (MCP) keeps a notification stream open for the changes it cares about. As soon as a notification arrives, the application refreshes its tool registry and updates the capabilities available to the LLM. In protocol version 2026-07-28, that stream is opened by a `subscriptions/listen` request with a `notifications` filter, such as `"toolsListChanged": true`. Tool change events are available only from servers that declared `"listChanged": true` in their tools capability. The `notifications/tools/list_changed` message has no `id` and expects no response, so the typical reaction is a new `tools/list` request. Delivery isn't guaranteed, so poll as well.